**Manufact plugin: server and observability tools**

Manufact is a Claude marketplace plugin for deploying, monitoring and managing MCP (Model Context Protocol) servers and MCP Apps in the Manufact cloud. It has six tools with "server" in their names:

- `list_servers`
- `get_server`
- `get_server_domain`
- `list_server_events`
- `get_server_client_breakdown`
- `get_server_tool_breakdown`

Alongside these server tools, the plugin provides `get_observability_overview`.